# Cloud permissions ticket: Compliance API enablement on AWS and Google Cloud

**Request.** Our team has one Claude Platform on AWS organization and one Claude Models on Google Cloud (Anthropic managed) organization. We want to enable the Compliance API on both and read the Activity Feed.

**No keys are requested.** Compliance API setup begins with enablement for every organization type. Claude Enterprise organizations go on to create a Compliance Access Key in claude.ai, and standalone Claude Console organizations on the Claude API go on to create a new Admin API key. Our two organization types stop after enablement and create neither.

**AWS grants**

| Principal | Purpose | IAM action |
| --- | --- | --- |
| The one enabling the API | Turn on the Compliance API | `UpdateComplianceSettings` on `Resource: "*"` |
| The feed reader | Read the Activity Feed with AWS credentials | `ListComplianceActivities` |

Enablement on AWS has two routes. Someone with the Admin role can open the Claude Console and turn on the **Compliance API** toggle at `platform.claude.com/data-controls/compliance`, or we can call Update Compliance Settings with AWS credentials. Both routes require `UpdateComplianceSettings`.

**Google Cloud grant**

The person enabling the API needs the `roles/claude.admin` IAM role. They open the Claude Console from the Google Cloud console and turn on the same toggle on the Compliance page. After that, our reader sends Google Cloud credentials to the base URL without the workspace, with this path added:

```
/v1/compliance/activities
```

**Note for the approver.** Standalone Claude Console organizations use that toggle too. There the requirement is the organization admin role, and the change applies immediately.